**The approval page, before and after a Linked billing app is live**

The approval page is where a person approves linking their organization to a Linked billing app, a feature of the Claude Platform OAuth beta. Two of its spend cap controls follow the app's status. While the app is in testing, in review, or not approved, the amount field opens at $50 USD and there is no **Continue without a limit** option. Once the app is live, the field opens empty and **Continue without a limit** is available.